`CreateZoomVideoSDKObj()` returns the singleton `IZoomVideoSDK*` that serves as the entry point of the Zoom Video SDK for Windows. The Windows API reference in the Zoom plugin of Anthropic's knowledge-work-plugins repository lists two setup methods on this object. `initialize(params)` initializes the SDK, is called once, and returns `ZoomVideoSDKErrors`. `addListener(delegate)` registers event callbacks and has a `void` return type.

```cpp
IZoomVideoSDK* sdk = CreateZoomVideoSDKObj();
ZoomVideoSDKErrors err = sdk->initialize(params);  // call once
sdk->addListener(delegate);                        // returns void
```